Before its relaunch, a secondhand bookstore wants Claude to write blurbs for 400,000 titles. The developer's plan is one giant submission, left unattended over the weekend.

The Message Batches API, Claude Platform's way to process Messages requests asynchronously in bulk, fits the job, and four habits improve the plan:

1. Dry run one request shape with the regular Messages API first, so validation errors surface before the shape is copied across the catalog.
2. Break the dataset into multiple batches, which are easier to manage. Here it is also required, since a batch holds at most 100,000 requests or 256 MB, whichever is reached first.
3. Check each batch's processing status regularly.
4. Add retry logic for requests that fail. One failed request does not affect the rest of its batch.